**Which channels can use an AWS role connected to Claude Tag**

Claude can use a connected IAM role in those Slack channels where the role's bundle applies, with limits for Slack Connect channels and channels that have guests. If you created the bundle while connecting (**New bundle**, **Bundle name**, **Create bundle**), no channel has the role yet, because a freshly created bundle has no places until you pick them. One role can't be connected in two bundles. The choice is made in the **Access bundle** list of Claude Tag's AWS role dialog, just before you click **Connect role**.